**A redacted form of a Claude API key**

A string like `sk-ant-api03-R2D...igAA` shows part of an API key with the rest redacted, serving as a hint about which key a record describes. The hint may also be missing, in which case the value is `null`. In the Claude API this hint appears on the `APIKey` object under the field name `partial_key_hint`.